Nadia is adding video interviews to a recruiting tool and has reached the point of filling in the settings object passed when a call starts. She wants to know which values she must supply and which she can leave out.

For the Zoom Video SDK UI Toolkit, three session configuration fields are required, according to the ui-toolkit skill of the partner-built Zoom plugin in Anthropic's knowledge-work-plugins repository: `videoSDKJWT`, `sessionName` and `userName`. The first holds the JWT, a signed token that the skill says must always be generated server-side. Two fields are optional: `sessionPasscode` and `sessionIdleTimeoutMins`. There are also settings for debug mode, web endpoint and language.

The skill's minimal example includes all three required fields:

```javascript
const config = {
  videoSDKJWT: "YOUR_JWT",
  sessionName: "test-session",
  userName: "User",
  featuresOptions: {
    video: { enable: true },
    audio: { enable: true }
  }
};
```